The lore companion for a fantasy game worked until a developer added a one-line banner, "2 matches in the bestiary", to the top of what the lookup tool sends back. Every request now fails validation.

The Claude Messages API has a strict rule here. The tool's output travels in a `tool_result` block, and its matches are `search_result` blocks, which are citable passages with a source and a title. Once any block in the `tool_result` content array is a `search_result`, every block in that array must be one. This array breaks the rule:

```json
[
  { "type": "text", "text": "2 matches in the bestiary" },
  {
    "type": "search_result",
    "source": "https://lore.example.com/marsh-wyrm",
    "title": "Marsh Wyrm",
    "content": [{ "type": "text", "text": "Marsh wyrms hunt at dusk." }],
    "citations": { "enabled": true }
  }
]
```

Removing the standalone `text` block clears the validation error. If the banner matters, it can move into a search result's own `content` array. Top-level user message content is looser and allows mixed block types.